# Language Red Flags in the Claude for Financial Advisors Compliance Checklist

Claude for Financial Advisors is an Anthropic plugin of ready-to-run workflows for Claude Cowork. Its compliance skill carries a reference file, `sec-compliance-checklist.md`, titled "SEC Compliance Checklist for Client-Facing Content." The file is a snapshot of the rules as of July 2026, and high-stakes reviews should verify it against current SEC guidance. Its later parts cover language red flags, a disclosures library, books and records under Rule 204-2, broker-dealer rules and a verdict rubric.

The language red flags apply to any audience and any channel. They are words and patterns to be marked for rework.

**Absolute assurances.** The flagged terms are "guaranteed," "assure," "promise," "no risk," "risk-free," "can't lose," and "safe" when it is used as an absolute.

**Predicted outcomes.** "Will" followed by an outcome, as in "will outperform" or "will grow," is flagged. The preferred wordings are "designed to," "seeks to," and "historically has."

**Rankings and implied endorsement.** "Best," "top," "#1" and "leading" are flagged when no substantiation and source accompany them. Superlatives about past picks are flagged when fair-and-balanced context is missing. The phrase "approved/vetted by the SEC" is flagged, and so is "RIA" (registered investment adviser) when it is used as a credential implying endorsement.

**Incomplete or pressured statements.** Three more patterns round out the list. One is a fee statement that omits material fee components, such as "we only charge X" when other costs exist. Another is a tax or legal conclusion stated as a certainty, such as "this is tax-free" without qualifiers or scope. The last is an urgency or pressure tactic, such as "act now before it's too late."